**Removing an item from a Slack channel in Claude Tag**

Taking something away from a Slack channel or workspace in Claude Tag works differently for each kind of item. For a connector, select its row in the place's **Claude's access** table to open the connector's page, then change where it applies under **Assign access**. For a repository, use the GitHub access configuration. Neither kind of row offers a menu. Plugins, skills, and domains can be removed on the place's page itself, through the row's menu, provided the row carries the label **Added here**.